# Two storage fields, one outcome: attaching a bucket for transcripts

Attaching is the Admin API step that sets a workspace to use External Storage, a customer-owned bucket under Enterprise Frontier Safeguards (beta). One attach request can name a bucket in `safeguards_storage` and in `transcripts_storage`, the latter being for Transcripts and Safety Cases.

The two fields share a fate when the transcripts side is refused. Anthropic returns a 400 error and alters nothing, which leaves the `safeguards_storage` from that request unattached as well. The right response depends on what the error reports.

**The `transcripts_support` check.** Here `error.details.error_code` is `storage_verification_failed`, and `error.details.failed_checks` contains a single object whose `check` is `transcripts_support`. The provider decides what follows. With Amazon S3, repeating the request achieves nothing, and the object's `message` explains the reason. With Google Cloud Storage, the `message` is an instruction: carry it out and send the request once more.

**The `already_registered` check.** For `transcripts_storage`, this goes to the Anthropic account team. On Amazon S3, the same check failing for `safeguards_storage` is handled as it is at activation, which can end in registering a new bucket name with its own key and roles. When an S3 setup's IAM roles have fixed names, `already_registered` at attach may also indicate that a different organization has used the AWS account.

**"Not yet" errors.** An error saying that storage can't be attached for transcripts yet also goes to the account team.

**All other checks.** Fix what the `message` describes and resend.

In each of these cases, the same request can be sent without `transcripts_storage`. If Anthropic accepts it, only `safeguards_storage` is attached. Should that request return `transcripts_storage_required`, use a bucket that can receive Transcripts and Safety Cases, or contact the account team.